Picture an organization with 45 members and a Python script that asks the Claude Admin API for them ten at a time. The `for` loop below prints all 45, because the SDK requests the next page on its own during iteration and treats `limit` as the page size. The invite, workspace member and API key lists work identically, so the rule covers `users.list`, `invites.list`, `workspaces.members.list` and `api_keys.list` under `client.organization`.

```python
client = anthropic.Anthropic()

users = client.organization.users.list(limit=10)

for user in users:
    print(f"{user.id}: {user.email} ({user.role})")
```